Lucas runs an MCP server for a small architecture studio, where drawings have names like `A-201.pdf`. His tool returns pointers to them, and he worries that such a file name tells the language model nothing about what is inside.

The optional `description` field of a `ResourceLink` exists for this in the Model Context Protocol (MCP) schema, version 2026-07-28. A `ResourceLink` points to a resource that the server is capable of reading, and `description` states what that resource represents. Clients can use the text to improve the LLM's understanding of the available resources, so it works like a "hint" to the model.

```json
{
  "type": "resource_link",
  "uri": "file:///drawings/A-201.pdf",
  "name": "A-201.pdf",
  "description": "Second-floor plan of the school extension"
}
```

Lucas writes one plain phrase per drawing. Making use of it is something clients can do, and the link remains valid without it.